**Getting quoted themes out of a set of notes**

To end up with a list of themes, each supported by a quote, a user can attach five interview notes and send Claude one request: "Go through these five interview notes and pull out the top themes, with a quote for each." Every one of the five gets read before the list comes back. The exchange illustrates a multi-step task in the unified Claude experience, which places chat and Claude Cowork in one conversation.